An editor at a trivia publisher, Sam, wants to see where the numbers in a draft answer came from, and he currently asks a colleague to trace each one. Tool use with Claude, in which the application runs a lookup and returns the output to the model, suits this. The April 3, 2024 Claude Cookbook recipe connecting Claude to the Wolfram Alpha LLM API (Python SDK, model set to `claude-haiku-5-5`) uses this prompt:

```python
prompt = f"""Here is a question: {user_message}. Please use the Wolfram Alpha tool to answer it. Do not reflect on the quality of the returned search results in your response."""
```

In the population example, Claude opened its final answer with "According to Wolfram Alpha," and used the figures that the tool had returned, such as 278 million for Indonesia. The recipe's code prints the tool result too, so Sam can compare both.